**Letting Claude Code read the bug tracker directly**

Priya maintains a mobile app, and each morning she copies ticket text from her team's issue tracker into Claude Code so Claude can work on the bugs. The copying is slow, and she wants Claude to search the tracker itself.

The Model Context Protocol (MCP) is built for this. MCP gives Claude Code tools beyond the ones it ships with, for jobs such as searching an issue tracker, querying a database or controlling a web browser. The extra tools are supplied by MCP servers, and a server runs either on your own machine or as a hosted service. Priya can browse the Anthropic Directory for servers to connect. She registers one from her terminal with `claude mcp add`, confirms the connection with `claude mcp list`, and then asks Claude about her tickets in a session.